The Claude Code Analytics API keeps historical data available. Past Claude Code analytics are retained and remain accessible through the API, and no deletion period is specified for them. Because the API, part of Anthropic's Admin API, returns metrics for one day per request, an earlier day is retrieved by setting the `starting_at` parameter to that UTC date in YYYY-MM-DD format, for example `2025-09-08`.